**Lifting a spoiler ban after the finale**

During a TV season, a fan companion app kept its agent away from spoiler sites. Once the finale aired, a script removed every site from the list and sent the update with `"blocked_domains": []`. The update failed with a 400 `invalid_request_error`.

Claude Managed Agents (beta header `managed-agents-2026-04-01`) refuses empty domain lists on `web_search` and `web_fetch`, whether the list is `blocked_domains` or `allowed_domains`. For an allow list, the message includes `allowed_domains: Empty list of domains is ambiguous. Provide at least one domain or null.` A list that is present needs at least one domain.

There are two ways to say "no restriction": leave the field out, or send `null`. This Python code builds the `configs` entry and leaves the field out when nothing remains to block:

```python
spoiler_sites = []

config = {"name": "web_search"}
if spoiler_sites:
    config["blocked_domains"] = spoiler_sites
```